**Where did Add from GitHub go?**

*I've looked all around the message box since my account switched to the combined chat and Cowork setup. Is there a setting I need to turn on?*

You haven't missed it. **Add from GitHub** isn't supported in the unified Claude experience, where chat and Claude Cowork share one conversation. You can confirm that you're in the unified experience by checking the message box: if it still shows both **Chat** and **Cowork** options, the unified experience hasn't been enabled for your account yet. **Add from GitHub** is one of a few features that differ there. Branching a conversation from an earlier point is also unavailable, and Dispatch has been retired.